**Q: A coworker said she "whiteboarded" a plan with Claude. What is that, and where does the thing end up afterward?**

She was using Claude Whiteboards, a beta feature that gives you a shared board for thinking through ideas with Claude. You supply the ideas by talking, typing, or sketching, and Claude organizes them into diagrams, flows, and groups. It draws what you describe with shapes, arrows, and sections.

A whiteboard is an artifact that you, your team, and Claude work on together, so it lives with your other artifacts. Every whiteboard you create is saved in the Artifacts tab, which is the place to look when you want to return to one.